Mei, a plant geneticist, complains that Claude's suggestions read like an introductory textbook. She asks about a failed cross and gets advice that could apply to any lab. When she does type out her background, she finds herself typing it again the next time she sits down.

The Claude Academy course AI Fluency for Scientists (beta) explains the symptom: AIs tend to give generic answers unless they have context about the user's work. Its section "Give AI the context and goals it needs" shows what an AI needs to know to be helpful and how to make that context persist between sessions. On finishing it, Mei would have an AI that already knows her research, her methods and her goals, plus five experiments to try with it.